A business school lecturer is preparing a class on product strategy. He wants an example of a startup that chose the phone over the desktop as the place where its customers do their work, along with the founders' own reasons.

Vibecode, a platform for building apps by conversing with Claude, fits the brief. Anthropic's case study gives its mission as democratizing mobile app development by meeting users where they already are, since custom software has been unrealistic for many small business owners, creators, and entrepreneurs.

Two founders explain the choice. "Most SMB owners run their business on their phone," said co-founder Riley Brown, using SMB for small and medium-sized businesses. "It's most convenient for them to build apps on their phone." CEO and co-founder Ansh Nanda added: "For humans, 80% of their attention is on mobile. Building for mobile was obvious."